**`401` `authentication_error` from the token endpoint**

A `401` `authentication_error` with the message `Authentication failed` is a response that a Workload Identity Federation (WIF) token exchange on the Claude API can return, for example to an EKS pod or another AWS workload. The response is opaque: it does not say why the token was refused. The deny reason appears in the Claude Console, on the authentication history page at `platform.claude.com/keys/workload-identity?tab=history`.